**A blank dropdown in a tool-server form**

Chiara's internal portal lets analysts attach outside tool servers to an agent session by filling in a form. One field says what kind of server it is, and when someone skipped the dropdown, the form saved an empty string or a null. After an upgrade, those entries began to be rejected.

The portal calls `setMcpServers()` in the Claude Agent SDK for TypeScript, which sets a session's MCP (Model Context Protocol) servers. Version 0.3.352 changed `setMcpServers()` to refuse an MCP server whose `type` is empty or null, with a clear error.

Chiara validates the form so that it never produces an empty or null `type`, and she cleans up the saved entries that contain one. She also shows the error in the portal, so that an analyst can see why the server was refused.